Nothing has been summarized yet, although a genealogy research chat on Claude Sonnet 5.5 is at about 90,000 input tokens. The developer suspects a misconfiguration.

The request opted into threshold compaction, the Messages API beta that summarizes older context, but set no trigger. The trigger is the input-token count at which compaction starts, and it defaults to 150,000, so 90,000 tokens is simply too early. To compact sooner, the developer sets a lower value, which must be at least 50,000. In Python:

```python
client = anthropic.Anthropic()
messages = [{"role": "user", "content": "Help me trace my family tree"}]

response = client.beta.messages.create(
    betas=["compact-2026-01-12"],
    model="claude-sonnet-5-5",
    max_tokens=16000,
    messages=messages,
    context_management={
        "edits": [
            {
                "type": "compact_20260112",
                "trigger": {"type": "input_tokens", "value": 75000},
            }
        ]
    },
)
```

With this setting, summarization begins once input tokens reach 75,000. A value such as 40,000 would fall under the minimum.